# Worked example: a first sign-in with Claude, from code to session

A notes app uses Sign in with Claude (beta) with the scopes `openid email` and authenticates with a client assertion, a short-lived JWT from its identity provider. Maya, who has never used the app, approves it, and the callback passes its `state`, `iss` and `error` checks.

**Exchange.** The back end POSTs this JSON to `https://auth.claude.com/v1/oauth/token`. The `code_verifier` is the PKCE value saved in Maya's browser session when the sign-in started.

```json
{
  "grant_type": "authorization_code",
  "code": "AUTH_CODE",
  "code_verifier": "STORED_CODE_VERIFIER",
  "redirect_uri": "https://app.example.com/claude/callback",
  "client_id": "clid_01ABcDeFgHiJkLmNoPqRsTuV",
  "client_assertion_type": "urn:ietf:params:oauth:client-assertion-type:jwt-bearer",
  "client_assertion": "ASSERTION_JWT"
}
```

The ID token comes back to the server without passing through her browser.

**Verification.** That token is a JWT of claims about Maya, signed by Anthropic. A JWT library checks the signature against the public keys at the discovery document's `jwks_uri`. The app was never switched to RS256, so ES256 is the only algorithm allowed, whatever else the discovery document lists. The `iss`, `aud`, `exp` and `nonce` checks also pass.

**Lookup.** The app searches by the `sub` claim, not by email, and finds nothing. It then uses the address provided by the `email` scope to see whether she has an account already, which avoids creating a second one. No account has it.

**Creation.** Maya is shown the app's privacy policy and its own terms, and the account is then created. The app stores her `sub` on it and starts its own session.

**Later visits.** Her next sign-in brings the same `sub`, so the app simply starts a session. The team's test app is a separate OAuth app and would receive a different `sub` for her.